Revoking or disabling a customer-managed key (CMEK), the key in your own key management service that Anthropic uses to encrypt your Claude Platform data, has limits. No data is deleted by it, and reads that already happened aren't undone. A small set of records also stays outside the key. Deleting the key is a different action, and you can't undo it.